**Design note: the boundaries on Claude's access to Microsoft 365**

Several separate controls limit what the Microsoft 365 connector lets Claude do with a work or school account.

**Inherited permissions.** Claude mirrors each user's existing Microsoft 365 access, so connecting gives a member no view of data they couldn't already see. Access happens at the user's request, or when a scheduled task that user set up needs it.

**Read-only by default.** Claude can send, create or update content only after write tools are enabled. Those tools depend on eight permissions in the updated consent set:

- Mail.Send: send and forward email
- Mail.ReadWrite: create, update and delete drafts; move and label messages
- Calendars.ReadWrite: create, update, delete and respond to events
- Files.ReadWrite.All: create, update and delete OneDrive and SharePoint files and folders, with deleted items going to the recycle bin
- MailboxSettings.ReadWrite: manage categories, inbox rules and automatic replies
- ChatMessage.Send: send a Teams chat message
- ChannelMessage.Send: post or reply in a Teams channel
- Chat.Create: start a new chat

**Label blocking, Enterprise plans only.** Owners and Primary Owners can select Microsoft Purview sensitivity labels to block, and review them in Organization settings > Data and privacy under Blocked sensitivity labels. The connector then refuses content with those labels and content whose label it can't determine, a password-protected file being one case. Mail folder lists omit such emails. The content remains available to members in Microsoft 365 itself.

**Revocation at two levels.** A member ends their own integration in Customize > Connectors. On Team and Enterprise plans, an Owner can remove the connector for the entire organization in Organization settings > Connectors.